A command that never completes, such as one waiting for input, blocks a persistent bash session, so a full implementation of the Claude API bash tool needs a timeout. Once the deadline passes, the application kills the shell and everything the shell spawned, then starts the session again. Reaching all of those children depends on bash having a process group of its own, which Python provides when `subprocess.Popen` is called with `start_new_session=True`.